**Upgrade checklist: file management code on the out-of-beta Claude Files API (TypeScript)**

A project that first adopted the Claude Files API during its beta can be checked against these items.

1. **SDK version.** Confirm that `@anthropic-ai/sdk` is 0.119.0 or later.
2. **Header.** Drop `files-api-2025-04-14`. The Files API has left beta, and `list`, `retrieveMetadata`, `delete` and `download` are called on `client.files` with no beta header.
3. **Platform.** Check where the code runs. The Files API is not available on Amazon Bedrock or Google Vertex AI.
4. **Call style.** `retrieveMetadata`, `delete` and `download` each take a plain `await`. The exception is `client.files.list()`, which is consumed with a `for await...of` loop.
5. **Choice of read call.** Code that goes through the stored files uses `list()`. Code that already holds one file's ID uses `retrieveMetadata(fileId)`. Either way `filename` and `size_bytes` are available.

A short smoke test exercises both read calls after the upgrade:

```typescript
import Anthropic from "@anthropic-ai/sdk";

const client = new Anthropic();

for await (const f of client.files.list()) {
  console.log(`${f.id}: ${f.filename} (${f.size_bytes} bytes)`);
}

const meta = await client.files.retrieveMetadata("file_011CNha8iCJcU1wXNR6q4V8w");
console.log(meta.filename, meta.size_bytes);
```

Replace the sample ID with one that the loop prints. The loop shows one line per stored file, with its ID, name and byte count. Listing is a free file operation, so repeating the loop adds no charge.